A pet-food subscription service wants to set its order-question agent's costs beside Anthropic's results for input trimming and context lifecycle levers (context editing, compaction and the prune). Its developer has priced a single run with a flat per-token rate.

A fair comparison needs Anthropic's method. Each cost in that measurement, made on August 19, 2026, is the mean of three runs, computed from the responses' usage fields at Claude Sonnet 5's list prices. Cache writes were priced at $2.50 USD and cache reads at $0.20 USD per million tokens. Those rates belong to Claude Sonnet 5; the cache read price differs by model. The requests had no thinking setting, so thinking was at the model's default, and about 3 in 10 Claude Sonnet 5 responses included it.

The developer should average three runs, price cache writes and reads separately, and record the thinking setting.